An operations director at a hotel group has seen five home-made versions of the same reporting routine saved in Claude by different staff. She wants people to stop adding new ones and rely on what the company distributes.

In Claude Desktop on 3P (third-party mode), the boolean key `skillCreationEnabled`, available since version 1.25927.0, lets users create and upload their own skills and lets Claude save skills. Her administrator sets it to `false`.

The key's reach is limited. Skill files added outside the app are not blocked. Skills already on a device stay usable, so the five existing versions keep working. Plugins from the organization are not affected, which suits her plan, and neither are bundled skills. If she wanted the bundled ones off too, the key for that is `disableBundledSkills`.